**A second model's answer without a second call**

Your code sends one request to `claude-fable-5-1`, a safety classifier refuses it, and the reply still arrives, written by a different model. The client never issued a retry, because the API performed it and returned a single response. Rate limit and overload errors don't trigger this; only a classifier refusal does. Requests inside a batch are left out, and so are requests on Microsoft Foundry. The feature is server-side fallback, a Claude API beta set up through the `fallbacks` request field.